**Default trigger for server-side compaction**

Server-side compaction on the Claude API (beta, edit type `compact_20260112`) summarizes older turns when a conversation crosses a token threshold called the trigger. By default the trigger is 150K input tokens. You can set your own threshold, but it has a floor of 50K. Given those sizes, compaction is most useful for long-horizon agent loops such as computer use or deep research.